When Ruby code has file contents in hand and wants to decide the name or content type that goes with them to the Claude API, it wraps the contents before uploading. The Anthropic Ruby SDK's class for that job is `Anthropic::FilePart`, which covers either attribute or the two together. Replace the placeholder path and `"..."` with real values.

```ruby
anthropic = Anthropic::Client.new
contents = File.read("/path/to/file")
file = Anthropic::FilePart.new(
  contents,
  filename: "/path/to/file",
  content_type: "..."
)
anthropic.files.upload(file: file)
```